An operations lead at a venture firm keeps a record of what each add-on brings into the team's AI assistant. For the newest request, she needs a count of the tools involved and a quick way to group them.

The add-on in question is the CB Insights plugin for Claude, and its listing in the Claude marketplace shows 15 tools. Three of them can be recorded individually:

```
api_chatcbi
api_rag
company_advanced_search
```

The remaining 12 share a naming pattern: each begins with get_company_, as in get_company_profile, get_company_funding and get_company_news.

Her entry can therefore read as two tools with the api_ prefix (api_chatcbi and api_rag), one named company_advanced_search, and 12 with the get_company_ prefix, which adds up to 15. She can check the names against the Tools list at claude.com/marketplace/plugins/cb-insights.